The tool description and the tool's return value are the two places to check when Claude's code misparses a result in programmatic tool calling, where Claude invokes tools from a code execution container on the Claude API (`code_execution_20260120` or later). The description should document the output format clearly. The tool should return string data that Claude can deserialize, such as the JSON string in this result:

```json
{
  "type": "tool_result",
  "tool_use_id": "toolu_01",
  "content": "[{\"customer_id\": \"C1\", \"revenue\": 45000}]"
}
```